**Tallying outcomes in a Claude Message Batch**

How many requests in a batch succeeded, and how many are still running? The Message Batches API answers with numbers on the Message Batch itself. One count, `processing`, covers unfinished requests, and four more follow the result types: `succeeded`, `errored`, `canceled` and `expired`. All five sit in the batch's `request_counts` object, which this Python SDK code prints:

```python
import anthropic

client = anthropic.Anthropic()

message_batch = client.messages.batches.retrieve("msgbatch_01HkcTjaV5uDC8jWR4ZsDV8d")
print(message_batch.request_counts)
```